A developer evaluating an invoice-summarizing agent writes a script that takes each record's `ref` value, opens that path and inlines the contents in a results page. It works until one value reads `../../notes.txt` and an unrelated file lands in the output.

Custom pages for a Claude hillclimb or eval treat a path taken from the data, such as an id or a `ref`, as data too. The script may read, inline or link it only if it is a regular file that resolves inside the flow directory, the folder that holds the run. For an inputs review page, where the user checks the eval's inputs, the boundary is the directory the inputs came from. Four forms are rejected: a symlink, `..`, an absolute path and a URL. The check covers plain links as well as files that get read or inlined.